# Comparison: what blocks automatic sync on GitHub and on GitLab in Claude plugin marketplaces

A Claude Team or Enterprise organization can have its plugin marketplace update automatically from GitHub or, in beta, from GitLab. The obstacles differ by host.

**On GitHub, the obstacles are approvals.** Two separate identities matter. The first is the person toggling automatic sync, whose personal GitHub connection must show admin-level access to the repository. A correctly installed Claude GitHub App doesn't substitute for this, and someone without admin access sees "Cannot access repository. Ensure the repository exists and the Claude GitHub App is installed" even though manual updates work. The second is the App installation, which needs its Webhooks (Read & Write) permission approved. An installation that predates the permission gets a "Claude is requesting updated permissions" prompt in GitHub, to be approved by a repository or organization admin.

**On GitLab, the obstacle is the access token.** When it can't manage webhooks, Claude shows "Finish webhook setup in GitLab" with a Webhook URL and a token displayed a single time. The admin adds the webhook under the project's Settings > Webhooks and enables Push events. Where the token goes depends on its type:

| Token shown | Action in GitLab |
|---|---|
| Secret token | Paste it into the Secret token field |
| Signing token (gitlab.com, self-managed 19.1 or later) | Select "Generate signing token," then replace the generated value with Claude's |

Test > Push events should report HTTP 200.

**A lost GitLab webhook token is replaced.** From the marketplace's menu, the admin opens "Configure webhook," clicks "Remove webhook," and then clicks "Enable webhook." Claude issues a new token, and the previous one no longer works.